Ambiguous, a workspace for human-AI collaboration with a plugin in the Claude marketplace, gives team members four listed ways to work with an AI coworker, an AI teammate that has its own identity in the workspace. According to the listing, a team member can send the coworker an email, message it in chat, assign it a task, or @mention it in a comment.